**Someone on our ops team periodically cleans up Azure keys. What happens if they delete the one attached to our Claude Platform workspace? Can we just attach another?**

You can't. On Claude Platform, attaching a customer-managed encryption key (CMEK) to a workspace is permanent: the key can't be removed from that workspace, and it can't be replaced with a different one. If the Azure Key Vault key is deleted, Anthropic can't recover the data that it protects.

Make sure that whoever manages the vault knows which key Claude depends on before you attach it. Setup also requires purge protection on the vault (`enablePurgeProtection` must be `true`), and you can't turn that setting off again once it's on.